A rerun of a machine diagnosis once left the top-ranked cause without an expected fix, with no visible sign of the gap, while candidate 2 had one. The Claude for Manufacturing breakdown-diagnosis skill records this finding and says a fixed shape is what stops it. All candidate causes, the leading one included, appear under "Evidence", then "First check", then "Expected fix and repair path". If the fix is absent, the reader sees a heading with nothing beneath it.